Sellers on a secondhand clothing app want to photograph a jacket and get a draft listing. The developer has set aside an afternoon to write code that reshapes each photo into whatever Claude's API expects.

No such conversion code is needed in Claude for Foundation Models, the beta Swift package that makes Claude a server-side model in Apple's Foundation Models framework on iOS, macOS, visionOS and watchOS 27 (all in beta). The app passes image content through the framework's standard session API, and the package converts it to the Claude API's image format.

The chosen model has to accept images. Each `ClaudeModel` declares its capabilities, and models whose capabilities include image input declare the framework's vision capability. Compiled-in constants carry the right capabilities, while a model ID that isn't compiled in needs its capabilities declared by the developer. Claude's Vision documentation gives the image requirements.